**How to adapt the commerce-agents merchant agent to a business with nightly rates**

The reference merchant agent in anthropics/commerce-agents can serve a domain whose price goes by another name, such as a nightly rate, a monthly fee or a tier price. These steps take a property that charges per night. `merchant_agent/` means `merchant-agent/core/merchant_agent/`.

**1. Start from the backend and the flows.** The agent helps an operator in the back office over one `MerchantBackend` (`merchant_agent/backend.py`). The skills in `merchant-agent/skills/` supply five flows: pricing-promotions, inventory-operations, catalog-listings, marketing-campaigns and performance-insights.

**2. Extend the field tuples.** Three tuples control which fields a staged (proposed) change may touch:

- `protected_fields` lists fields that can never be staged.
- `price_bearing_fields` lists the fields that the price cap reads.
- `listing_update_blocked_fields` lists fields that may not be part of a free-form listing update.

Append the nightly-rate field to these tuples where it applies. Never replace a tuple's existing contents.

**3. Review the guardrail limits.** The defaults in `merchant_agent/config.py` are demonstration values. The limits are `max_items_per_change`, `max_price_delta_pct`, `max_promotion_discount_pct`, `max_restock_quantity`, `max_campaign_budget` and `max_listing_field_chars`. `check_guardrails` (`merchant_agent/changes.py`) enforces them twice: once at staging, in `ChangeLedger.stage` or your backend's equivalent, and once in `check_apply_change` (`merchant_agent/gates.py`), which uses whatever config holds at apply time.

**4. Fix the approval settings before you deploy.** Put the name of your real approval surface, the place where changes get approved, in `approval_surface`. That value and `require_host_approval` are rendered into the static prompt and into refusals. They are therefore per-deployment settings, and a later change to either requires a redeploy.